# Troubleshooting: Get RBAC Role returns 400 or 404

**Symptom.** A call to the Claude API endpoint `GET /v1/organizations/rbac_roles/{rbac_role_id}`, which looks up an RBAC (role-based access control) Role, fails instead of returning the role.

**Where to look first.** Open the response body and read `error.details.error_code`. This is the field in which Get RBAC Role reports its own error codes, of which there are three.

| HTTP status | Value of `error.details.error_code` |
|---|---|
| 400 | `organization_type_not_supported` |
| 400 | `parent_organization_required` |
| 404 | `rbac_role_not_found` |

**If the status is 400.** The status alone is not enough to identify the problem, because two of the endpoint's codes share it. Find out whether the body says `organization_type_not_supported` or `parent_organization_required`, and record the exact code when you report the failure. It is also worth confirming what kind of organization you are calling from, because the RBAC Roles API is offered to Claude Enterprise organizations and to no others.

**If the status is 404.** Only one endpoint-specific code is paired with this status, `rbac_role_not_found`. Compare the ID at the end of your URL with the ID of the role you intended to fetch, character by character.

**If none of the three codes is present.** Like any method of the Claude API, Get RBAC Role can also return the API's general HTTP errors. A failed call is therefore not guaranteed to match a row in the table, and it should then be handled as a general error.